Where in the request does a whole-job token allowance go? A developer at a craft brewery is wiring `claude-opus-5-6` into a batch-planning tool with the Python SDK, and her first draft put the allowance next to `model` as its own argument.

The feature she wants is task budgets, an advisory token budget for Claude's full agentic loop, in beta on the Claude API. Two placements matter. First, `task_budget` is a field inside `output_config`. Second, the request needs the beta header `task-budgets-2026-03-13`, which the Python SDK sends through `betas` on a `client.beta.messages` call:

```python
client = anthropic.Anthropic()

with client.beta.messages.stream(
    model="claude-opus-5-6",
    max_tokens=128000,
    output_config={"task_budget": {"type": "tokens", "total": 64000}},
    messages=[{"role": "user", "content": "Plan next month's brewing batches."}],
    betas=["task-budgets-2026-03-13"],
) as stream:
    response = stream.get_final_message()
```